Paying half the standard Claude API price, on both the tokens sent in and the tokens generated, is possible when a workload does not need immediate responses. Such requests can be submitted together through the Message Batches API, where every kind of usage is charged at the 50 percent rate. To read its price list, treat MTok as one million tokens: two million tokens at $5 / MTok come to $10.